An unexpected prompt cache miss partway through a Claude Opus 5.5 or Claude Fable 5.2 conversation can come from a change in output speed. For example, an application might run its first ten turns at standard speed and then turn on faster output for the eleventh, and that switch misses the cache. The control involved is fast mode, which a Claude API request on those two models turns on with `speed: "fast"`.